It is reporting season, and a business journalist needs a company's earnings, its most recent earnings, its upcoming ones and a transcript to quote from. She wants to know which tools to look for in the S&P Global plugin for Claude.

S&P - Deterministic Retrieval, a Kensho-built plugin in the Claude marketplace, lists four earnings and transcript tools:

```
get_earnings_from_identifiers
get_latest_earnings_from_identifiers
get_next_earnings_from_identifiers
get_transcript_from_key_dev_id
```

Three of them concern earnings, with separate names for the latest and the next. The fourth concerns transcripts, and its name ends in `_from_key_dev_id` where the earnings tools end in `_from_identifiers`. The listing names transcript intelligence as one of the uses for which it considers the plugin ideal, and it says that results come back cited.